A bug report lands on Tunde's desk at a logistics startup. It quotes the ID of one entry in the change history of an agent's memories and says, "look at this one." Tunde does not want the whole history. He wants that single entry.

The agent's memories live in a memory store on Anthropic's beta API, where the entries are called memory versions and every change to a memory adds one. To fetch exactly one, Tunde uses the Retrieve a Memory Version endpoint:

```
GET /v1/memory_stores/{memory_store_id}/memory_versions/{memory_version_id}
```

Two IDs go into the path: `{memory_store_id}` names the store, and `{memory_version_id}` names the version from the bug report. The request differs from the listing call, `GET /v1/memory_stores/{memory_store_id}/memory_versions`, only by that final segment, which narrows it to a single version.